**Responding to a replaced subagent model**

During an interactive Claude Code session, you may see a notice that lists the model a top-level subagent requested next to the model it received instead. The cause is the `availableModels` allowlist in your settings, which didn't permit the requested one. To control the outcome, find the blocked value, for example in the subagent's `model` field, and change it to a model that `availableModels` allows.